Ad spend that produces no conversions can be tracked down on every connected ad platform from Claude, using the Windsor.ai for Social Ads plugin. Finding the spend comes first, and the fix waits for the user's approval before it is made. The plugin's command for this find-then-fix task is:

```
/wasted-spend
```